**Asking a person before anything is deleted**

Femi's cleanup script lets Claude list and delete log files. He wants listing to start immediately, but deletion should wait for his approval.

The Anthropic TypeScript SDK's beta tool runner starts tools during streaming when `runToolsEagerly: true` and `stream: true` are set. Passing a call to `runner.deferToolCall()` when it appears holds it until the loop body ends, and it won't have started yet. `runner.deferredToolCalls` lists held calls without waiting, so Femi reads it after the stream ends.

```ts
const runner = anthropic.beta.messages.toolRunner({
  model: 'claude-sonnet-5-6',
  max_tokens: 1000,
  messages: [{ role: 'user', content: 'Clean up the log files in /tmp/demo.' }],
  tools: [listFiles, deleteFile],
  stream: true,
  runToolsEagerly: true,
});

for await (const messageStream of runner) {
  for await (const event of messageStream) {
    if (
      event.type === 'content_block_start' &&
      event.content_block.type === 'tool_use' &&
      event.content_block.name === 'delete_file'
    ) {
      runner.deferToolCall(event.content_block);
    }
  }

  const held = runner.deferredToolCalls;
  if (held.length > 0 && !(await confirm(held))) break;
}
```

`confirm` is his own approval prompt. If he declines, `break` means the held call never runs.